Clue lists, solver hints and theme descriptions all get measured somewhere in a crossword app's Python backend, and the same block of request code has been copied into five modules. The developer wants one function that takes text and returns its size for Claude.

A small wrapper around the Claude API's token counting method in the Anthropic Python SDK does the job:

```python
from anthropic import Anthropic

client = Anthropic()
def count(text: str) -> int:
    return client.messages.count_tokens(
        model="claude-opus-5-6",
        messages=[{"role": "user", "content": text}],
    ).input_tokens

print(count("7 Across: Flightless bird of New Zealand"))
```

The helper places the string in a single user message, calls `count_tokens`, and returns the integer in `input_tokens`. It works for any string, whether typed inline or read from a file. Because counts are model-specific, keep the `model` value, here `claude-opus-5-6`, matched to the model that the app uses for inference.